`Examples/ClaudeExample` is a runnable command-line target in the repository of Claude for Foundation Models, the beta Swift package for using Claude in Apple's Foundation Models framework. It streams a chat turn to the terminal. Adding the `--search` flag enables server-side web search for that turn. The target needs a macOS 27 host to run.